Medgate decided, after its three-month pilot, to roll out Claude Code and the methodology of its consulting partner OWT across its entire engineering organization. Paul de La Rochefoucauld, the telemedicine provider's CTO, is quoted in Anthropic's case study: "We're developing at startup speed with enterprise reliability." The study presents the rollout decision as following from the pilot's success.